**Q: I've been squeezing my MCP tool descriptions under 2,048 characters because the Agent SDK cuts them there. Is that still the limit?**

That number is out of date. Two releases of the TypeScript Claude Agent SDK raised it:

- Version 0.3.295: MCP tool descriptions that the model loads through tool search were changed to be cut at 16,384 characters instead of 2,048.
- Version 0.3.296: the default limit on MCP tool descriptions sent up front, and on MCP server instructions, went from 2,048 to 4,096 characters.

Both changes included in-process SDK servers. The limit depends on how a description reaches the model: one of 10,000 characters fits when loaded through tool search but exceeds the 4,096 default when sent up front.